# Design review: an automation that raises Claude Enterprise spend caps

**Proposal under review.** A finance script would download the Claude Enterprise spend CSV, read group totals from it, and call the Analytics API to raise caps whenever a group reaches its limit.

**Comment 1: the CSV has the wrong grain.** Spend in that file is reported per member. Group totals require joining it to the organization's mapping of members to groups. For usage and cost by group, the Analytics API already provides the breakdown, and a Primary Owner generates the key for it. On the analytics dashboard, the Skills view can be filtered by group.

**Comment 2: the write goes to the wrong API.** The Analytics API is for reading usage. Caps for individual members are set through the Spend Limits API, so any per-member cap change in the script belongs there.

**Comment 3: an automatic raise skips the review.** A cap-increase request should prompt someone to look at the spend first. Claude Academy's example company, Pluto, shows why. Its Platform group hit its cap and asked for more, but the review found that routine pull-request summaries running on the most capable model accounted for most of the spend. Pluto left the cap alone and set a lower default model on the Engineering role held by Platform's members. One month later the group was under its cap with no drop in work volume. The proposed script would have raised the cap without examining that cause.

**Requested changes**

- Read group usage and cost from the Analytics API.
- Send the figures to a reviewer, who decides whether usage is the symptom (adjust the settings) or the cap is too low (re-base it).
- Call the Spend Limits API for per-member cap changes only after that decision.